**Capping tokens for a reply versus a whole job**

A grant-writing agent drafts proposals through many back-and-forth requests with tools. Its developer lowered the per-reply length cap, expecting the whole job to shrink, yet jobs still run long and some replies now end abruptly.

The Claude API has two token limits with different scopes. `max_tokens` is a stop: the API enforces it on one response, and the model can't see it. With thinking on, it covers thinking and tool calls as well as text, so a low value can end a request before any answer is written. A task budget is a signal: one allowance counted across the whole loop, visible to the model, and not enforced.

The developer should keep `max_tokens` as a backstop above what healthy replies need and add a task budget for pacing. A budget set too tight can make the model stop early or scale the task down.